**Where do I even start looking for whatever is causing `credential_host_restricted` on my Claude Tag credential? The error doesn't name it.**

The cause is a domain entry, which the message calls a network rule, and it can be in any Bundle. With the Claude Tag API (beta, Claude Enterprise organizations only), search in this order:

1. List your Bundles, and read each Bundle's domain entries.
2. Look for a block entry that matches the host. Entries that require approval appear as block entries too.
3. If nothing matches, look in claude.ai. The API's list leaves out Bundles that Claude Tag manages.
4. If the entry isn't in claude.ai either, ask your Anthropic account team.

When you don't need the host, dropping it from the request spares you the search.